Between appointments, a freelance bookkeeper named Hanna types "Log this call." and nothing else. She hasn't said which meeting she means, and she doesn't want the wrong one attached to a client's record.

The crm-autopilot skill in Anthropic's small-business plugin has a log-call example built around this same request. When no specific event is named, the skill falls back to the most recent completed meeting in the last 24 hours. That choice is an inference, so Claude confirms the meeting with the user before proceeding. In the example, which uses sample data, the question reads:

> "Logging the 'Acme — technical deep dive' call from 10:00am this morning — correct?"

The user confirms, and Claude then reads the event's details, such as its length and external attendees. For Hanna, that confirmation question is the moment to check that the meeting Claude found is the one she meant.